November 30, 2026 was the removal date announced for a speed option on Claude Opus 4.8, and Claude Opus 5.5 was the model to migrate to in order to keep it. Past that date, a request to `claude-opus-4-8` that set `speed: "fast"` would get an error. The deprecation notice was dated October 30, 2026, and covered fast mode for Claude Opus 4.8.